**Is there a separate client class for managing Claude files in Java?**

*I found the upload call and now I'm hunting for some second service object that handles deletes and downloads. Does one exist?*

You already have it. In the Claude Java SDK, the whole Files API (the feature that lets you upload a file and refer to it later by ID) hangs off one accessor, `client.files()`, where `client` is your SDK client. It exposes five operations:

- `.upload(...)`
- `.list()`
- `.delete(String fileId)`
- `.download(String fileId)`
- `.retrieveMetadata(String fileId)`

The Files API is out of beta, so these calls need no beta header. That header-free usage requires SDK 2.56.0 or later, so confirm the version in your build before writing against `client.files()` this way.